**What stays the same when a Claude Code hook switches form**

Adding or removing `args` on a Claude Code command hook moves it between exec form, which spawns the executable directly, and shell form, which goes through a shell. The switch doesn't change which path placeholders are available, because both forms support the same ones. The script's access to environment variables holds too: any command hook script can read `CLAUDE_PROJECT_DIR`, and a plugin's hook scripts can additionally read `CLAUDE_PLUGIN_ROOT` and `CLAUDE_PLUGIN_DATA`.